The agentic loop is the pattern that Delba de Oliveira's July 22, 2026 article "Building verification loops in Claude Code with skills" said most agentic coding sessions follow. The user asks for a change. Claude then gathers context, takes action and verifies the results. If needed, it loops back to gather additional context. The article's diagram numbers the stages as 1. gathering context, 2. taking action and 3. verifying results.